**Incident review: a 400 error halfway through a Claude Enterprise Analytics API export**

*What happened.* An overnight job was exporting an organization's Claude spending from a cost endpoint of the Claude Enterprise Analytics API. It saved its pagination cursor, the marker that requests the next page of results, so that it could resume after a restart. Between two runs, an engineer widened the product filter from the first query string below to the second:

```
products[]=chat
products[]=chat&products[]=claude_code
```

The job resumed with the saved cursor and received a 400 error.

*What we ruled out.* The filter syntax was correct, since this API expresses a list by repeating the bracketed parameter name once per value. The `anthropic-version` header, which belongs on every request, was present on the failing call.

*Cause.* On the cost and usage endpoints, a cursor is valid only for the query that produced it. Sending an old cursor alongside a different `products[]`, `group_by[]`, `order_by`, date range or any other filter produces a 400 error.

*Fix.* The job now saves the full set of query parameters next to the cursor. When the saved parameters differ from the current ones, it discards the cursor and requests the first page with no cursor at all.

*A proposal we rejected.* Restarting repeats requests, so a teammate suggested a second Analytics API key for extra throughput. That would gain nothing. The limit is counted for the whole organization rather than for each key, and it defaults to 60 requests per minute shared by all of this API's endpoints. If restarts push us past that, the route is to ask our Anthropic account team about adjusting the limit.